To test a responsive design, a developer can have Claude view the running application in Chrome as though it were on a mobile device, or at a custom viewport. Both forms of emulation, mobile devices and custom viewports, are features of the Chrome DevTools plugin. That plugin is listed in the Claude marketplace and is also called Chrome DevTools MCP.